Silence on an endpoint registered for restrictions and bans of Claude API user profiles is expected rather than a sign of a broken setup. Registration is allowed in the organization webhooks beta, yet Anthropic sends nothing for these event types because their delivery isn't live. The two types concerned are `user_profile.enforcement_action_opened`, for the start of an enforcement action, and `user_profile.enforcement_action_resolved`, for its end.